A platform engineer at a retail company is replacing a folder of hand-written HTTP requests with a Go provisioning program. She needs to create a record at /v1/deployments, read it back and change it later, and she wonders whether each step needs its own result struct.

The beta service `client.Beta.Deployments` in the Anthropic Go SDK covers all three steps, and each returns `*anthropic.BetaManagedAgentsDeployment`:

```go
created, err := client.Beta.Deployments.New(ctx, newParams)
fetched, err := client.Beta.Deployments.Get(ctx, deploymentID, getParams)
changed, err := client.Beta.Deployments.Update(ctx, deploymentID, updateParams)
```

`New` takes `anthropic.BetaDeploymentNewParams` and sends POST /v1/deployments. `Get` takes a deployment ID with `anthropic.BetaDeploymentGetParams` and sends GET /v1/deployments/{deployment_id}. `Update` takes the ID with `anthropic.BetaDeploymentUpdateParams` and uses POST on that same path, so one helper function can handle all three results.